The MCP Scientific Computing Interest Group does not build or maintain domain MCP servers. A domain server here means an individual Model Context Protocol (MCP) server for a particular software package, code or dataset. The charter puts building such servers out of scope because it is not protocol work, while noting that they are valuable inputs to the group's use-case gathering.